"I put the failed job away, so its leftovers are gone too, right?" asks a new hire on an apartment-maintenance ticketing agent after a memory rebuild broke partway through.

They are still there. A Claude Managed Agents dream (research preview on the Claude API) writes its results to an output memory store that is separate from the input store, and that output has a lifecycle of its own. When a dream ends as `failed` or `canceled`, the output store persists with partial contents, which lets the team inspect what was produced before the stop. Archiving the dream with the Python call `client.beta.dreams.archive(dream.id)` does not touch the store.

Once the new hire has looked through the partial notes and decided they are not needed, the store has to be cleaned up separately through the Memory Stores API.